**Q: I love cooking from recipes Claude finds, but I'm always redoing the amounts for more people. Is there an easier way?**

On web and desktop, Claude can display a formatted recipe card when you ask about a recipe, and the card handles this for you. Within it you can change the number of servings or switch the units of measurement. Clicking "Get cooking" launches a step-by-step interface that walks you through the recipe.

Recipe cards require web search to be enabled. They also don't appear on mobile: in Claude for iOS and Android the recipe arrives as text in the conversation, so use Claude on web or desktop when you want to adjust servings on the card.